After reading a generated study plan, a principal investigator wants to reword the part that describes the treatment, by hand, while leaving the other parts alone.

The clinical-trial-protocol skill in Anthropic's anthropics/healthcare GitHub repository makes that possible through markdown waypoints, the files that Steps 2, 3 and 4 save in the `waypoints/` directory:

- Step 2 writes `02_protocol_foundation.md` (sections 1-6).
- Step 3 writes `03_protocol_intervention.md` (sections 7-8).
- Step 4 writes `04_protocol_operations.md` (sections 9-12).
- Step 4 also writes `02_protocol_draft.md`, the concatenated complete protocol.

These are human-readable protocol documents that users can edit directly. The investigator opens `03_protocol_intervention.md`, which holds the intervention details, and makes her changes there. The skill preserves the individual section files alongside the concatenated draft for easier regeneration.